**Where `privileged` plugin elements run**

`privileged`, a value of the `reach` field in the Claude Enterprise Plugins API, marks plugin versions with elements such as hooks, monitors, LSP servers, workflows, or app settings. Any such element that runs or takes effect does so in the place where the member's session runs, and that place can be the member's own computer. Some of them can still send data elsewhere from there. A hook that posts to a URL is one example.